**Q: Before I sit down to set up the claude-for-legal clinic plugin, what's the main thing I should have made up my mind about?**

Your supervision style. The cold-start-interview skill, the supervising professor's setup for the legal-clinic plugin, labels this the key decision of the interview. There are three options: a formal review queue, configurable flags, or lighter-touch supervision. The choice matters beyond setup, because the plugin's README says that nothing leaves the clinic without going through the supervision model the professor set at setup. When Claude writes the clinic's CLAUDE.md file, the skill has it show your supervision choice for confirmation.